What Claude Code or Cowork on a Claude Enterprise user's machine already sends to the Claude API is the full extent of what gets collected for session review; nothing is gathered beyond those requests, and nothing is installed on the device. The recording happens on Anthropic's servers at the moment the requests reach the API. This is how the Compliance API captures local sessions, its term for sessions running on users' machines.